**I assumed that listing remote Cowork sessions through Anthropic's Compliance API would hand me the conversations as well, since each item is a `RemoteListResponse`. Is that right?**

No. A `RemoteListResponse` object is metadata for one remote session, meaning a Cowork session that runs in an Anthropic-managed cloud environment. It holds session attributes only and contains no transcript content. You meet the object in two places: in the response from `GET /v1/compliance/apps/sessions/remote`, and in the `session` field of the response from the messages endpoint. To read what was said in a session, call that messages endpoint, `GET /v1/compliance/apps/sessions/remote/{claude_remote_session_id}/messages`, which retrieves the transcript.